**Our machines need a proxy to get out. `ALL_PROXY` is already set, so Claude Code can download our org settings, right?**

Set `HTTPS_PROXY` as well, even when `ALL_PROXY` already names the proxy. If the fetch of server-managed settings (the configuration Team and Enterprise Owners define in the claude.ai console) must pass through a proxy, Claude Code accepts `HTTPS_PROXY` from any of three places:

- An endpoint-managed `env` block delivered through MDM or `managed-settings.json`, which requires Claude Code v2.1.223 or later
- The shell environment
- User settings

Don't depend on the server-managed `env` block for this. A cached `HTTPS_PROXY` from that block is withheld until the server confirms the payload, so it can't carry the fetch that does the confirming.